A developer at a property-maintenance scheduling company is charting how often each approval rule applied over the agent's whole history. The oldest tool call records give the outcome but never say which rule produced it, so a column in her chart is blank.

In Claude Managed Agents (beta), tool use events name the permission policy in an `evaluation` object. Events recorded before that field was introduced omit it. The policy can still be worked out from the `evaluated_permission` field:

- `"allow"` with no `evaluation` should be read as `always_allow`, the policy that runs calls without a check.
- `"ask"` with no `evaluation` should be read as `always_ask`, the policy that holds each call for approval.

A `"deny"` without `evaluation` is a separate case. It appears when the agent names a tool not enabled in the session, and the server refuses without evaluating a policy.